### Pasting my key into main.go "just for now"

*Hacking on a weekend project with the Anthropic Go SDK. It's only on my laptop, so can I paste the key string into `option.WithAPIKey` and move on?*

Don't hardcode it. For local development, the preferred setup is the constructor with no arguments, which picks up credentials from `ANTHROPIC_API_KEY`, `ANTHROPIC_AUTH_TOKEN`, or an `ant auth login` profile:

```go
client := anthropic.NewClient()
```

Set one of those up and your source file never contains a key. The explicit form exists for a narrower situation, when you have to inject a specific key into the client:

```go
client := anthropic.NewClient(
    option.WithAPIKey("your-api-key"),
)
```

That version also needs the `github.com/anthropics/anthropic-sdk-go/v2/option` import. A laptop project that can read its environment has no reason to use it.